A `499` in the nginx access logs followed later by `zoom_request_finished status: 200` in the app logs means a Zoom Scribe fast-mode transcription succeeded and just the browser-side request path was lost. Telling an origin success apart from a browser or edge timeout is the reason to log, per request, the upstream elapsed time, the response payload size and top-level keys, and the file's name, size and mime type. Both points come from "Common Drift and Breaks", the Scribe troubleshooting guide in the partner-built Zoom plugin of anthropics/knowledge-work-plugins.